The Print.com connector for Claude provides shipping estimates for Print.com orders. It shows the user which shipping options are available, and each option comes with four pieces of information: the carrier, the service, the price and the delivery date. Among the connector's eight tools is `get_shipping_possibilities`. Print.com BV publishes the connector on the Claude marketplace.